Start with the ten models that support beta per-message effort (changing effort partway through a Messages API conversation) on the Claude API, then remove Claude Mythos 5.2 and Claude Mythos 5.1. What remains is Claude Fable 5.2 and 5.1, Claude Opus 5.6, 5.5 and 5, Claude Sonnet 5.6 and 5.5, and Claude Haiku 5.5. That set of eight is the feature's supported list on Claude Platform on AWS.